**Telemetry endpoint** and **Allowed workspace folders**, two settings on the Claude for Government **Config** page, gained warnings in release 2026.12.02.1. A **Telemetry endpoint** triggers one when it ends in `/v1/logs`, `/v1/metrics`, or `/v1/traces`. An **Allowed workspace folders** entry triggers one when it doesn't start with `~`, `/`, a drive letter, or a folder variable such as `%OneDrive%`. The value still saves, and values that were saved earlier show the warning too.